**Hi! I'm pretty new to this and I'm planning a Unity project with Zoom video in it. I found a feature in the native Zoom Video SDK that I really like. Can I just go ahead and build around it?**

Check first. The partner-built Zoom plugin for Claude, in the anthropics/knowledge-work-plugins repository, has a Unity reference in its `video-sdk` skill that advises treating the Unity wrapper as a "potentially partial feature surface versus native SDKs." In other words, the wrapper may offer only some of what the native Android, iOS and macOS SDKs offer. The reference therefore says to validate each API or event you use in the wrapper's reference docs before implementation. Look up the calls and events your feature depends on there before you write code against them.